Cleaning up a Claude Managed Agents session takes an extra step when the agent still has a workflow run in progress. Two things can go wrong: the archive or delete request might be rejected with a 400, or the archive goes through and ends the open run. The safe order is to have the agent stop its runs, or to let every run finish, and only then call `sessions.archive()` or `sessions.delete()`. Seeing the session status `idle` does not replace that step.